**`POST /anthropic/v1/sessions` on Amazon Bedrock**

`POST /anthropic/v1/sessions` is the beta Create Session endpoint for Claude Managed Agents on Amazon Bedrock. Its body has two required parameters: `agent`, which identifies the agent, and `environment_id`, the ARN of the sandbox where the built-in tools run. Among the optional parameters are `budget`, `execution_identity` and `initial_events`. Two headers are accepted, `anthropic-version` and `anthropic-beta`, and both are optional.

```json
{
  "agent": "<agent ID>",
  "environment_id": "<sandbox ARN>"
}
```